An aquarium shop's water-chemistry advisor shows the agent's activity as a live feed. The last entry is always missing, because the code decides whether to quit before it displays anything.

The reference loop for a Claude Managed Agents event stream, here in the TypeScript SDK, passes every event to your own `handle` function first and tests for the end afterwards:

```ts
for await (const event of stream) {
  handle(event)
  if (event.type === 'session.status_terminated') break
  if (event.type === 'session.status_idle') {
    if (event.stop_reason.type === 'requires_action') continue
    break
  }
}
```

There are two ways out. One is a `session.status_terminated` event. The other is a `session.status_idle` event whose `stop_reason.type` is anything other than `requires_action`, meaning `end_turn`, `retries_exhausted` or `budget_reached`. A `requires_action` idle means the agent is waiting on the client, so the loop continues while the shop's code answers. On self-hosted sandboxes, such an idle with nothing to answer signals a failed worker.